Forty small scripts power a comic-book shop's listing writer, and a developer must move them all to the shop's Google Cloud project. Before editing, he wants a search list of command-line options that stop working after the move.

Three groups of `ant` CLI options belong on it for Claude Models on Google Cloud (Anthropic managed):

- `ANTHROPIC_WORKSPACE_ID` and `--workspace-id` send a header that the platform refuses. He unsets the variable, drops the flag, and supplies the workspace through `ANTHROPIC_GOOGLE_CLOUD_WORKSPACE_ID` or `--google-cloud-workspace-id`.
- `--base-url` and `ANTHROPIC_BASE_URL` aren't used. The URL override on this platform is `--google-cloud-base-url` or `ANTHROPIC_GOOGLE_CLOUD_BASE_URL`, and that URL receives the Google token.
- `ant beta:worker` isn't supported, so a script that calls it cannot be carried over unchanged.

The migrated scripts should run on the latest `ant`, 1.43.0 or later.